**For big fan-out jobs I only ever want my reviewer agent doing the work, though the lead should still be able to call the test writer directly. Can Claude Managed Agents express that?**

Yes, because the two delegation paths have separate lists. In Claude Managed Agents (beta), `subagents` names the agents a lead can spawn directly. The `workflows` block names the agents offered for workflow runs, the mechanism suited to work with many pieces, such as hundreds of documents. The second list can be shorter than the first. In the Python SDK, the lead's `multiagent` argument looks like this:

```python
multiagent={"type": "multiagent_20261001",
            "subagents": {"type": "enabled",
                          "predefined_agents": [reviewer.id, test_writer.id, {"type": "self"}],
                          "inline_agents": {"type": "disabled"}},
            "workflows": {"type": "enabled", "predefined_agents": [reviewer.id],
                          "inline_agents": {"type": "disabled"}}}
```

Workflow runs get only the reviewer. Direct delegation also reaches the test writer and `{"type": "self"}`, a copy of the lead.